**The Vault login for Compose, host and Helm chart installs**

Whether a self-hosted Claude Managed Agents server runs under Docker Compose, directly on a host, or from the server Helm chart, the same HashiCorp Vault login fits. The server presents a role ID together with a secret ID. The role ID is written in the settings file, and the secret ID is read from a file such as `/run/vault/secret-id`. This method is `approle`, configured under `secret_store` through `approle.role_id` and `approle.secret_id_file`. It is one of three methods, and only one may be set.